Marta maintains a Model Context Protocol (MCP) server that users install as a local package, and her company also hosts a remote version. She wants one document that tells clients both where to connect and how to install the package.

These jobs belong to two formats. An MCP Server Card, the static metadata document introduced by SEP-2127 (a Final Extensions Track proposal created 2026-01-21), describes remote MCP connectivity only. Locally installable packages and their runtime configuration are described by the MCP Registry's `server.json`, and the Registry owns that schema. The Server Card extension defines no `Server` superset and no package-installation types.

Marta therefore publishes a Server Card for the hosted endpoint and describes the installable package in a Registry `server.json` entry. SEP-2127 records the design as accepted, so she checks current field requirements in the extension's specification.